The Blender connector does not work on claude.ai in the browser. It needs Blender running on the same machine as Claude, and for that reason it requires Claude Desktop. A person who normally chats with Claude on the web and wants help with an open Blender scene has to add the connector in Claude Desktop on the computer where Blender runs.